A development officer at a refugee support organization has a call with a foundation on Thursday. Her usual preparation is an hour of digging through old emails and the foundation's website the night before.

She can hand that first pass to the `/donor-and-funder-relations` skill in Claude for Nonprofits, which runs in Claude Cowork. She tells Claude who the call is with and what she wants from it, such as learning whether the foundation would consider a new program. Claude prepares a brief drawn from her organization's records and from public sources.

She should also ask Claude to say what it couldn't find. Those details are hers to track down before the call takes place.